`"display": "summarized"` inside the `thinking` object makes Claude Haiku 5.5 return summarized thinking, as Claude Haiku 4.5 does. By default, Claude Haiku 5.5 leaves the `thinking` field of every thinking block empty and supplies only a `signature`. A Messages API request that asks for summaries looks like this:

```json
{
  "model": "claude-haiku-5-5",
  "max_tokens": 16000,
  "thinking": { "type": "adaptive", "display": "summarized" },
  "messages": [{ "role": "user", "content": "..." }]
}
```